**Q: My MCP server declares the skills extension, but I only ever hand out skill URIs through the server instructions. Surely I can skip the listing method?**

You can't skip it. Under SEP-2640, the MCP Skills Extension proposal created on 2026-04-23, a server declaring the `io.modelcontextprotocol/skills` extension MUST implement `skills/list`, the method that returns the skills the server serves. A skill is a directory of agent instructions with at least a `SKILL.md`.

The obligation is to implement the method, and its result MAY be empty. Your server can therefore answer with an empty `skills` array, while the skills you mention in the instructions stay readable by URI through `resources/read`. SEP-2640 is a Final proposal preserved as a historical record, so consult the current MCP specification for any later changes.